`blocked_domains` and its counterpart `allowed_domains` keep their names when a project switches from the Messages API web search and web fetch server tools to Claude Managed Agents. What changes is their location. The Messages API takes them per request, while Managed Agents takes them once, on the agent, inside the tool's `configs` entry of the prebuilt toolset `agent_toolset_20260401`. Each tool carries its own list, and one entry may hold an allow-list or a block-list, never both.

```json
{
  "type": "agent_toolset_20260401",
  "configs": [
    {
      "type": "web_fetch",
      "name": "web_fetch",
      "enabled": true,
      "blocked_domains": ["ads.example.com"]
    }
  ]
}
```